**`agent_id` and `sub` in a Managed Agents grant**

`agent_id` and `sub` are the Anthropic-set claims that describe the calling agent in a Claude Managed Agents workload authorization grant, a beta JWT that an authorization server exchanges for an access token. `agent_id` is the ID of the agent making the call, such as `agent_011CYm1BLqPXpQRk5khsSXrs`. The exception is an inline agent or an outcome evaluation, where it holds the ID of the session's agent. `sub` is an identifier for the agent that is built from `tenant` (the ID ending the customer's issuer URL) and `agent_id`.